**Q: I'm reading through the cwc-makers plugin. Am I right that its `/maker-setup` command has model invocation disabled in the frontmatter?**

Yes. The frontmatter, meaning the settings block at the top of `commands/maker-setup.md`, sets `disable-model-invocation: true`. In the anthropics/claude-plugins-official repository the whole block reads:

```yaml
---
description: Onboard a Code-with-Claude Makers Cardputer — fetch the build-with-claude repo, flash firmware, and install the Claude Buddy apps.
disable-model-invocation: true
---
```

Those are its only two keys. The cwc-makers README lists `/maker-setup` as user-invocable and as the intended entry point for onboarding a Cardputer-Adv: you plug in the device and type the command. It describes the plugin's two skills, `m5-onboard` and `cardputer-buddy`, as also being auto-triggered by Claude when relevant.